**OpenTelemetry spans from the Anthropic TypeScript SDK**

OpenTelemetry support in `@anthropic-ai/sdk`, the Anthropic TypeScript SDK, depends on one condition: your application has registered an OpenTelemetry tracer provider. With a provider in place, the SDK emits a span, a single unit of a trace, for each request that it sends. The ratio is one span per request. These spans can then be sent on to your observability platform.